**Q: Zoom RTMS connection keeps dropping. What am I missing?**

Check heartbeat handling first. The RTMS 5-Minute Preflight Runbook in the Zoom plugin (anthropics/knowledge-work-plugins) states that no heartbeat handling means unexpected disconnects, so your integration needs to handle the heartbeat ping/pong exchange as the protocol defines it. The runbook's connection check has two more parts. Track one active connection per stream or session reference, and implement a reconnection strategy explicitly. If your code ignores pings, that alone lines up with the drops you describe, and an explicit reconnection strategy covers what your service does after a connection is lost.